**Four misconceptions about on-demand compaction**

On-demand compaction is a beta on the Claude Messages API, enabled by the `compact-2026-09-04` header. The application sends the `compaction` parameter, gets back a signed `compaction` block containing a text summary, and uses that block in place of the summarized messages. Several reasonable guesses about it turn out wrong.

*"The files stay available after summarizing."* They don't. A chart image, a PDF document, a `container_upload` block or a fetched URL in the replaced messages is gone. Whatever a later turn relies on has to be restated or uploaded once more.

*"Threshold compaction can act as a safety net afterward."* Threshold compaction, identified as `compact_20260112`, can't run on a request that carries a signed block.

*"Once my async tool finishes, I can compact."* The tool's real state is not what matters. With async tools, a `tool_result` block may have `status: "running"`, and a request that sets `compaction` gets a 400 error whenever its `messages` contain one. The error lasts while the block is there, even after the work completes. A token counting request that sets `compaction` receives the same error.

*"Compaction always summarizes everything and always pauses the chat."* That describes only the basic loop. One variation, compaction that keeps recent turns, leaves the latest turns verbatim. Another, compaction in the background, lets the conversation continue during summary writing. You can use both at once. If your application sends thinking blocks back and uses either, preserved thinking becomes a further thing to handle.